A market research firm classifies open-ended survey answers in large overnight runs and imports the results into its warehouse once a month. The developer set the import deadline by counting from the moment each run finished, and he now finds that the oldest results can no longer be downloaded.

The runs use Claude's Message Batches API, which processes Messages API requests asynchronously. Batch processing stores request data and response data for up to 29 days, and the count starts at batch creation. The timestamp that matters is `created_at`, not `ended_at`. Processing can take up to 24 hours, so a slow batch has used up part of its window by the time it ends.

The fix is to compute the deadline from `created_at`, or to fetch the results and save a copy as soon as processing ends. After 29 days, results are no longer available for download.